**Why vendor documentation is not copied into @claude plugins**

Documentation from vendors such as Atlassian, Salesforce and Snowflake carries restrictive terms, according to the contributing guidelines for Anthropic's @claude service plugins. Copying it word for word is ruled out, and the guidelines warn that substantial paraphrase can also be an issue. A contributor therefore writes an original summary that describes the shape of the vendor API in their own words. This is the rule for reference docs in the GitHub repository anthropics/claude-tag-plugins.